**An eval run with nothing to test**

Starting Claude Code's plugin eval command outside the plugin root, or on a plugin that has no suite yet, can leave it without test cases. It looks beneath the eval directory in effect for `<case>/prompt.md` or `<case>/case.yaml`. A filter given with `--case` or `--tag` that matches nothing leads to the same empty result, even when case files exist. Changing to the plugin root handles a wrong starting location, and `claude plugin eval init` writes a suite where none exists. In all of these situations `claude plugin eval` reports "No eval cases found".